**A parser that must tolerate unexpected key sources**

Tomás is building an internal dashboard that shows, for each external identity provider his team registered with Anthropic, where its signing keys come from. His first draft throws an error on any value outside a fixed list of three.

The data he needs comes from the Claude API's compliance activities feed, `GET /v1/compliance/activities`. When an OIDC federation issuer (a registered external identity provider) is created, the feed records `platform_federation_issuer_created`, and its `jwks_source` field says how the issuer's token-signing keys are obtained. The typical values are:

- "discovery": from the issuer's OIDC discovery document.
- "explicit_url": from a fixed JWKS URL.
- "inline": the keys were supplied directly at registration.

The list is not closed. `jwks_source` is a string, and an unrecognized source is recorded verbatim. Tomás should label the three typical values and display anything else exactly as it arrives.